**Unset `prefix_mismatch_behavior`: the 400 is uncertain on four models**

With `prefix_mismatch_behavior` unset, Claude Fable 5.1, Claude Opus 5.5, Claude Sonnet 5.5 and Claude Haiku 5.5 might or might not return a 400 for a request that fails the preserved-thinking check (a replayed `thinking` block no longer matching its conversation). A single outcome promises nothing about later requests. On Amazon Bedrock and Google Cloud Vertex AI, the 400 applies to accounts and projects that first used Claude there on or after August 31, 2026; earlier ones might or might not get it.